An `evaluated_permission` value of `ask` puts a custom tool call on hold in Claude Managed Agents (beta). The application must not run the tool yet. It first sends a `user.tool_confirmation` event with the call's event ID in `tool_use_id` and a `result` of `"allow"` or `"deny"`. It executes the tool only if it approved the call. In Python, an approval looks like this:

```python
client.beta.sessions.events.send(
    "sesn_011CZkZAtmR3yMPDzynEDxu7",
    events=[
        {
            "type": "user.tool_confirmation",
            "tool_use_id": "sevt_011CZkZbMpR8aS3Wtv5Yq2Ln",
            "result": "allow",
        },
    ],
)
```